**Q: Past the basics, what special features hang off the Zoom Video SDK root? I'm after sub-sessions and real-time media streams in particular.**

The Windows guide in the partner-built Zoom plugin (`anthropics/knowledge-work-plugins`) groups seven advanced helpers at Level 1 on `IZoomVideoSDK`:

- `getSubSessionHelper()` has `createSubSession(name)`, `joinSubSession(id)`, `leaveSubSession()` and `getSubSessionList()`.
- `getRealTimeMediaStreamsHelper()` returns `IZoomVideoSDKRTMSHelper*` (RTMS), with `startRealTimeMediaStream()` and `stopRealTimeMediaStream()`.
- `getNetworkConnectionHelper()` has `getNetworkType()`.
- `getCRCHelper()` has `callCRCDevice(address, protocol)`.
- `getIncomingLiveStreamHelper()` has `bindIncomingLiveStream`, `unbindIncomingLiveStream` and `startIncomingLiveStream`, each taking a `streamKeyId`.
- `getBroadcastStreamingController()` has `startBroadcast()` and `stopBroadcast()`.
- `getBroadcastStreamingViewer()` has `joinBroadcast(channelId)`.